Chess club volunteers type up results however they like: "Round 3, Okafor beat Lindqvist with black." The developer of the club's ratings site knows the four values that every result should become, and wonders where that layout is supposed to be written down when calling Claude.

With structured outputs on Claude Platform, the layout travels with the request as a JSON schema, a description of field names and their types, and Claude's response follows it. The developer decides the shape. When working in the Anthropic Python SDK, a Pydantic `BaseModel` class can act as the schema, passed through `output_format`:

```python
import anthropic
from pydantic import BaseModel

class GameResult(BaseModel):
    round_label: str
    white_player: str
    black_player: str
    winner: str

client = anthropic.Anthropic()
note = "Round 3, Okafor beat Lindqvist with black."

response = client.messages.parse(
    model="claude-opus-5-6",
    max_tokens=4096,
    output_format=GameResult,
    messages=[{"role": "user", "content": f"Extract the game result from: {note}"}],
)
print(response.parsed_output)
```